Consider a Claude Platform vendor running two models that the Platform Zero Data Retention terms cover, where Anthropic has set a later date for only one. The other model's traffic must be separated, approved customers from unapproved, before the vendor accepts. The dated model's traffic is due for separation by its date. If the vendor wants zero data retention (ZDR) on the dated model before then, the required action is accepting those Platform Zero Data Retention terms.